A genealogy site stores a single true-or-false flag per Claude model to record whether its family-history narratives can be generated at higher speed. The flag became unreliable once the site added a second platform and an agent.

Fast mode, set with `speed: "fast"` for up to 2.5x higher output tokens per second, exists only on select models. Support must be checked for the exact model, platform and API, because each combination has its own status (available or research preview) and beta header requirement. Claude Opus 5.6 has it on the two Google Cloud platforms but not on the Claude API. Claude Fable 5.2 has it in the Messages API but not in Managed Agents. Claude Opus 5 is in research preview on the Claude API and needs `fast-mode-2026-02-01` for Messages API calls. The lookup should use all three keys and note that Microsoft Foundry uses `-fast` deployments without `speed`.